"Where do I set this up from code, and where do I see what already ran?" asks a new hire at a marina-booking company. His Python service needs an agent to review berth reservations every evening.

Both answers point to the Deployments API, a part of the Claude API. It creates and manages scheduled deployments in Claude Managed Agents, which start agent sessions on a recurring cron schedule, and it lets him inspect their run history. The feature is in beta, and its beta header is `managed-agents-2026-04-01`. The Python SDK places creation under `client.beta`:

```python
deployment = client.beta.deployments.create(
    name="Evening berth review",
    agent=agent.id,
    environment_id=environment.id,
    initial_events=[
        {
            "type": "user.message",
            "content": [{"type": "text", "text": "Review tomorrow's berth reservations."}],
        },
    ],
    schedule={
        "type": "cron",
        "expression": "0 18 * * *",
        "timezone": "America/New_York",
    },
)
```

Here `agent` and `environment` are objects that he created beforehand.